A bike courier dispatch service gave Claude a weather function, and now the developer needs to detect when Claude wants it run and with what arguments. His parser looks only for text and comes back empty.

When Claude calls a tool through the Messages API, two parts of the response show it. The `stop_reason` field is `"tool_use"`, and the `content` array includes a `tool_use` block, which describes the call:

```json
{
  "type": "tool_use",
  "id": "toolu_01T1x1fJ34qAmk2tNTrN7Up6",
  "name": "get_weather",
  "input": { "city": "San Francisco" }
}
```

The `name` tells the dispatch code which tool Claude called, and `input` carries the arguments, here the city San Francisco. The `id` identifies this particular call, and the code repeats it as `tool_use_id` when it returns the result. The parser should check `stop_reason`, find the block whose `type` is `tool_use`, and run the function before sending another request.